**Q: Checking my reading of the mcp-builder pagination pattern: on the last page of results, `next_offset` is left out entirely. Correct?**

Correct. In the SDK v2 guide of the mcp-builder skill (anthropics/skills repository), list and search tools accept `limit` and `offset` arguments and report where the next page starts. The page object holds `total`, `count`, `offset`, the items themselves, and `has_more`. The `next_offset` field joins them only when more results remain:

```typescript
const page = {
  total: data.total,
  count: users.length,
  offset,
  users,
  has_more: hasMore,
  ...(hasMore ? { next_offset: nextOffset } : {})
};
```

On the final page, `has_more` is false and the object has no `next_offset` key.